Leila, counsel at a brokerage, has one dispute in federal court and another in a state court. She asks whether the same rule on when and what to preserve applies to both.

According to the `legal-hold` skill in the `litigation-legal` plugin of Anthropic's anthropics/claude-for-legal repository, it may not, because preservation duties vary materially by forum. The skill says federal common law (via Zubulake, Residential Funding and Rule 37(e)) differs from state practice. States differ from one another on trigger timing, scope, sanctions and remedies for spoliation, meaning lost or destroyed evidence. In some matters, regulatory preservation obligations such as SEC Rule 17a-4 and HIPAA overlay the civil rules.

The skill therefore describes the trigger, scope and sanctions exposure cited in its draft legal hold as a starting-point read for the forum named in the matter. Leila should confirm them with counsel before issuing, refreshing or releasing either hold.